**Digits-only answers from Claude Opus 5.6 at `medium` effort feed our shipping quotes. I figured arithmetic was safe. Is it?**

Not always. At `low` or `medium` effort, a request for nothing but a number occasionally leads Claude Opus 5.6 to skip steps and get the calculation wrong. Since your application depends on those answers, put this in the system prompt:

```text
Before you give a number, work the calculation out step by step, in your thinking or with a tool, even when the user asks for the number only.
```

The instruction places the working in the model's thinking or in a tool. Anthropic's testing showed significantly fewer errors with this text, and output tokens rose by only a very small amount.